A team ID read from a Claude Enterprise usage row, such as `rbac_group_012rppKaSVsmTo6NqRDXQXNF`, can be sent straight back in the `rbac_group_ids[]` filter. It has the same tagged `rbac_group_...` spelling as in the activity resources, so one team keeps one ID across them. Users who belonged to no RBAC group on the UTC day in question fall into a single unassigned row with a null ID. The field is `rbac_group_id`, and the legacy `GET /v1/organizations/analytics/user_usage_report` endpoint, which needs a `read:analytics` key, fills it only when the request groups by it.